**`runner.Params` in the Anthropic Go SDK**

`Params` is an exported field of the Go SDK's tool runner, the beta helper that manages the conversation loop between Claude and your tools. Because the field is exported, code can assign to its members directly while a conversation is under way. `System` and `Tools` are exceptions: they cannot change during a run unless the runner was created with `DisableThread` set. The `Compaction` param also can't be placed in `Params`, and the next `NextMessage()` or `NextStreaming()` call clears it and returns an error.

```go
runner.Params.MaxTokens = 2048
runner.Params.MaxIterations = 10
```